**Q: I assumed I could restart Claude Code or change its renderer whenever I liked, but it refused both today. Is my install broken?**

These are known refusals, each with its own message. Claude Code can decline a restart with `Can't restart while work is running in the background`. It can also decline to switch renderers, and that refusal has two forms:

- `Cannot switch renderers while work is running in the background`
- `Cannot switch renderers in this session`

Read the wording to see which case you have. The restart message and the first renderer message both name running background work as the obstacle. The second renderer message says that switching isn't possible in the current session and doesn't mention background work.